Operational safety work at remote mining sites is checklist-heavy and investment-rich, which made mining a meaningful growth area for AI consulting alongside retail and financial services. That was the view Justin Spratt gave Anthropic on behalf of Quantium, the AI and data analytics company. He traced the firm's readiness to twenty years of building data assets for banks, governments, retailers and health organizations, which left Quantium with a data foundation, customer relationships and an operational track record already in place.